**Fallback traffic that uses more rate limit than expected**

Suppose 30 attempts on one fallback model in a minute are each refused at fast speed and then run at standard speed. Together they consume 60 requests of that model's per-minute allowance, not 30. The doubling belongs to server-side fallback on the Claude API, which moves a refused request to another model: each attempt that goes from a fast-speed refusal to a standard-speed run counts as two against the model's requests-per-minute limit.